**Q: I work at the bench and have never had formal bioinformatics training. I assume the Nextflow skill in Anthropic's Bio-Research plugin is meant for computational specialists and not for me. Is that right?**

No, you are the intended user. The `nextflow-development` skill, found in the Bio-Research plugin of Anthropic's knowledge-work-plugins repository, defines its target users as "Bench scientists and researchers without specialized bioinformatics training who need to run large-scale omics analyses." It names three such analyses: differential expression, variant calling and chromatin accessibility analysis. The skill runs them through nf-core pipelines on local or public sequencing data, so a bench scientist with one of those three goals matches the audience it describes.